`ccr_agent_proxy_network_events_listed` is a Compliance API activity type, returned by GET `/v1/compliance/activities`, that records access to a Claude Code network activity export for a given hour. Its `hour` field holds the UTC hour that was exported, in date-time format, and the field is optional and can be null. Its boolean `failed` field is true when the export request did not complete successfully.